Sending a beta header once, on the call that produces a summary, is not enough. Consider a chat service on the Claude API that summarizes old turns and then runs dozens of ordinary requests with the resulting signed `compaction` block at the front of `messages`. All of those ordinary requests have to carry the header as well, just as the summarizing call did. The header value is `compact-2026-09-04`, which enables the on-demand compaction beta.